**Q: Small startup here, three engineers, and all we want is to put Claude inside our product through the API. What type of organization does that make us, and where do we run it?**

Building with the Claude API is the job of a Claude Console organization. Its administrator manages it in the Claude Console, at platform.claude.com/settings/organization. The other kind, a Claude Enterprise organization, exists for using Claude apps such as claude.ai, which is a different purpose from yours.

A Claude Console organization can be arranged in two ways. It can be linked under a parent organization, the outer layer that a company with Claude Enterprise normally has, or it can stand alone with no parent at all. Your startup does not need a parent organization in order to have a Claude Console organization.